**Isn't `UpdateKey` how you assign a key to a workspace?**

*I gave our engineer every encryption key action on Claude Platform on AWS, expecting that to let him put our registered key on an existing workspace. Apparently not?*

Right, those actions only manage registrations of customer-managed encryption keys (CMEK). Attaching a registered key counts as a workspace operation. For an existing workspace he needs `UpdateWorkspace` (`POST /v1/organizations/workspaces/{id}`), and for a new one the action is `CreateWorkspace` (`POST /v1/organizations/workspaces`).

The workspace action is only half of it. The principal that attaches the key also needs these permissions on that AWS KMS key:

```text
kms:DescribeKey
kms:Encrypt
kms:Decrypt
```